A self-hosted sandbox in Claude Managed Agents (beta) does not keep tool output away from Anthropic. Just as with a cloud environment, the conversation history and tool results go to the Managed Agents service, which Anthropic operates, because that is how the model receives the result of each tool call. Neither environment type changes the compliance coverage of Managed Agents or how long it keeps conversation history.